# Decision Guide: Is a Task Right for the Ralph Loop Plugin?

The Ralph Loop plugin keeps Claude Code working on one prompt, iteration after iteration, until completion. Its README sorts tasks into good and poor fits, and these questions follow that sorting.

**Can success be defined clearly?** Well-defined tasks with clear success criteria fit, and tasks with unclear criteria do not. Clear completion criteria is the first of the README's four prompt-writing practices, alongside incremental goals, self-correction and escape hatches. Its example drops the instruction "make it good" for a todo API. It asks for working CRUD endpoints, input validation, passing tests with coverage above 80% and a README with API docs, followed by the completion promise, the phrase that signals the work is finished.

**Can the result be checked automatically?** Work verified by tests or linters is a good fit.

**Does the task need repeated refinement?** Getting tests to pass is the README's example of a suitable task. One-shot operations are unsuitable.

**Can the user walk away?** Greenfield projects that run unattended suit Ralph. Tasks that require human judgment or design decisions do not.

**Is it a production bug?** Ralph is not good for production debugging, and the README says to use targeted debugging instead.

The README also reports three real-world results for the approach. Six repositories were generated overnight in Y Combinator hackathon testing. One $50k contract was completed for $297 in API costs. An entire programming language, "cursed", was created over 3 months.